A language school's admin screen lists pending agent actions with checkboxes and a single Submit button. Behind it, the developer wrote a loop that makes one network call per ticked row.

The loop is unnecessary in Claude Managed Agents. Each decision on a paused tool call is a `user.tool_confirmation` event, and several of them can travel together in one `events` request. Submit can collect a decision per row and send them all at once, approvals and denials side by side:

```json
{ "type": "user.tool_confirmation", "tool_use_id": "sevt_abc123", "result": "allow" }
{ "type": "user.tool_confirmation", "tool_use_id": "sevt_def456", "result": "deny", "deny_message": "Edit the draft timetable instead" }
```

Every event names its own call through `tool_use_id`, the `sevt_...` event ID of the triggering tool-use event. The optional `deny_message` reaches the agent as the rejected tool result, so it can adjust its approach.